**Q: I gather the commerce-agents merchant agent only tracks goals I've actually given it and isn't meant to make one up. True?**

True. Anthropic's `performance-insights` skill in anthropics/commerce-agents says not to supply a target the operator has not stated. A target stated in the conversation or held in `recall_memories` turns a summary into a pace report: the figure so far, the share of the period elapsed, and what the rest of the period must average, computed from returned figures.

The skill also says to recall the operator's stated seasonal patterns before calling a swing unusual, and to say which pattern it does or does not fit. Goals or patterns stated during the flow are saved with `save_memory`, so later summaries can pace against them.